The binder-gauntlet back-tests page in Anthropic's anthropics/life-sciences repository did not calibrate any of its developability descriptors against measured expression or solubility. It notes that public datasets of laboratory-tested de novo designs exist, naming Proteinbase as one, and reproduces none of them. A customer with the right to use such a dataset could compute the calibration, the page says, after first checking the dataset's terms for the intended use.